**The Finance plugin for Claude Cowork and the variance-to-slides task**

A variance workbook compares actual results against plan. Claude Cowork can read such a workbook and turn it into three board-ready executive slides, a headline page, a drivers page and an outlook page, written out as a .pptx file. Claude Academy catalogs this use case as "Variance to exec slides," a 10-minute Finance task.

One starting point for the task is the Finance plugin, a bundle of skills for Cowork. It streamlines finance and accounting workflows, from journal entries and reconciliation to financial statements and variance analysis, with the aim of speeding up audit prep and month-end close and keeping the books clean. The plugin ships with `/financial-statements` and seven other close-week skills, and it already knows how to read a variance table and frame it for an executive audience.

Two of those skills bear on variance work:

| Skill | What it produces |
|---|---|
| `/financial-statements` | An income statement, a balance sheet and a cash flow statement, with period-over-period comparison and variance analysis |
| `/variance-analysis` | A decomposition of financial variances into drivers, with narrative explanations and waterfall analysis |

The first skill generates the statements themselves. The second breaks a variance into the factors behind it and explains them in words.

The plugin is not a prerequisite for the slides. Where an admin manages plugins and has not yet made Finance available, an analyst skips the plugin and gives Cowork the slide-building prompt directly, because that prompt works without it.